Authenticating a curl call that lists memory versions on Amazon Bedrock relies on AWS credentials. In Anthropic's sample for the beta List Memory Versions endpoint of the Claude API, the access key ID and secret access key are passed as a colon-separated pair, and a second option gives the region-specific signing string:

```bash
--user "$AWS_ACCESS_KEY_ID:$AWS_SECRET_ACCESS_KEY"
--aws-sigv4 "aws:amz:$AWS_REGION:bedrock"
```

The scheme in use is AWS Signature Version 4, known as SigV4, and the curl option that applies it is `--aws-sigv4`.